Whether a missing qualification removes a candidate, affects the ranking, or merely forgoes a small bonus depends on where the requirement is placed. Absence is disqualifying only for must-haves. Ranking is produced by the weighted, scored should-haves. Nice-to-haves add a little positive weight and can never rule someone out. These three tiers, whose placement counts for more than wording, make up the rubric in hiring-screener, a skill in Anthropic's Small Business plugin.